Batching similar operations into one code execution, where possible, improves the performance of programmatic tool calling on the Claude API. In this feature, Claude writes a script that calls the developer's tools inside a container provided by the code execution tool (`code_execution_20260120` or later). Between the tool calls of a single execution the model is not re-sampled, so latency falls. Strictly sequential workflows, in which Claude must reason over each result before the next call, are a weak fit because that round trip can't be skipped.